**Are owners exempt from Claude Tag read-only mode?**

*I'm an organization owner, so I figure read-only mode only blocks regular members and I can still flip Claude on or off myself. Right?*

That is mistaken: owners get no exemption. While Claude Tag read-only mode is on, claude.ai and Slack refuse the kinds of change it covers no matter which person attempts them, and turning Claude on or off is one of those kinds. What an owner does control is the mode itself, which is switched on and off in claude.ai. To make a covered change, send it through the Claude Tag API (beta, Claude Enterprise only) if an endpoint exists for it, or turn the mode off first.